`response.content[-1]`, the final content block of a Claude Messages API response, shows whether a `max_tokens` stop interrupted a tool call. When that block has type `tool_use`, resend the same `messages` and `tools` with a larger limit to get the full call. The check suits requests without strict tools only; with strict tools, retry after every `max_tokens` stop. Resumable Messages (beta) requests have separate steps. Here is the Python SDK pattern, where `client`, `messages` and `tools` come from the original request:

```python
if response.stop_reason == "max_tokens" and response.content[-1].type == "tool_use":
    response = client.messages.create(
        model="claude-opus-5-6",
        max_tokens=4096,
        messages=messages,
        tools=tools,
    )
```